**I halved `max_tokens` on our Claude API coding agent and the average cost per run dropped. That's a win, right?**

Probably not, because cost per run is the wrong unit. Divide spend by the number of tasks actually solved and compare again.

Anthropic measured this in its own coding runs. A tight cap cut off a large share of attempts, and few of those truncated attempts solved the task. The capped runs spent less per attempt but bought proportionally fewer solves, so cost per solved task did not improve. That result is directional, so confirm it on your own eval. Counting responses with `stop_reason: "max_tokens"` will show how many of your attempts the lower cap is truncating.